Vendor security reviews and vendor documents held in the Drata platform can be listed from Claude with `Drata_listVendorSecurityReviews` and `Drata_listVendorDocuments`. Both belong to the Drata plugin in the Claude marketplace, whose six vendor tools also include `Drata_listVendors` for listing vendors, `Drata_getVendor` for getting one, `Drata_createVendor` for adding one and `Drata_deleteVendor` for removing one.